**Q: If I switch to a dynamic workflow, Claude is still choosing each next step as the run goes along, right?**

No. That describes the other two approaches in the Claude Agent SDK. With a single agent, and with subagents that a lead agent spawns, Claude decides turn by turn what runs next.

In a dynamic workflow, the script decides what runs next. Claude writes a JavaScript orchestration script for the task and hands it to the `Workflow` tool, and the Claude Code runtime executes it in the background. The subagents still do the judgment work on each item, but connecting logic such as filtering, loops, and verification passes is plain code. Dynamic workflows require Claude Code v2.1.154 or later (Python `claude-agent-sdk` 0.2.90 and up).